How many times will Claude's script ask for data? The developer of an electric-vehicle charging network's usage assistant can't know in advance, since one question touches two stations and another touches thirty.

A client for programmatic tool calling on the Claude API, in which a model such as Claude Opus 5.6 calls tools from code in a code execution container, therefore runs as a loop. After each continuation it checks `stop_reason` and the `caller` of every `tool_use` block. A pause looks like `stop_reason: "tool_use"` together with a caller naming a code execution version:

```json
"caller": { "type": "code_execution_20260120", "tool_id": "srvtoolu_abc123" }
```

In that case the client runs the lookups and sends one user message containing a `tool_result` for every pending programmatic call, along with the full history, the `container` ID and the original `tools`. Then it checks again. The code execution tool must be version `code_execution_20260120` or later.